Whether a Claude API request in a Linked billing integration needs a beta header depends on one thing: does it send `billing_policy`? If it does not, no Linked billing beta header is required. If it does, the request must carry the header for this beta feature, whose value is `user-profiles-billing-2026-10-01`. Linked billing is the arrangement where a customer's organization covers the cost of an approved app's usage.